**Briefing: OpusClip's plan for proactive agents**

OpusClip is an AI video clipping platform that more than 16 million creators and media companies use to turn long-form content into short-form social video. Its ten-person B2B revenue team builds its own go-to-market (GTM) workflows with Claude Code, as described in the customer case study "OpusClip builds its GTM engine with Claude Code."

*Current state.* The team's weekly revenue report summarizes external call transcripts, combines them with data from HubSpot, Linear and internal calls, and produces an eight-section executive brief in about 15 minutes. The team had moved from Claude Opus 4.5 to 4.6, whose larger context window lets it load multiple transcripts and data exports in a single session. Franz-Josef Schrepf, Head of Enterprise Revenue and Partnerships, described the result: "Claude will feed back the top 10 decisions I need to make this week. Suddenly the dots between sales, product, marketing, and CS connected themselves." CS stands for customer success.

*Stated next step.* OpusClip said it would shift from on-demand workflows to proactive ones. An on-demand workflow waits for someone to type a slash command, such as /renewal-analysis, or for a scheduled report to come due. A proactive agent flags risks and surfaces insights continuously.

*Work under way.* At the time of the case study, the team was actively building toward three use cases:

1. An agent that triages inbound campaign replies.
2. A pre-call research agent.
3. An account-health watcher for CSMs (customer success managers).

All three were presented as goals in progress rather than finished tools.